Working from a run's events and threads alone yields inferences, and they should be labeled that way. A developer using the Claude Managed Agents beta ends up in that position when the agent's plan cannot be printed or trusted: the session has been archived, a run hasn't ended, nothing has run so far, the agent has lost the text, or the printed phases fail to match `workflow_run.created`. In each of these example cases the dynamic workflow itself stays unread.